**My chat history is getting huge. I assumed I'd have to write my own summarizer prompt. Can the Messages API shrink the conversation for me when I ask?**

It can. The feature is on-demand compaction, in beta on the Claude API since September 14, 2026. Compaction replaces a run of messages with a summary of them. The flow has three steps:

1. Send a Messages request with the `compact-2026-09-04` beta header and the top-level `compaction` parameter.
2. Read the signed `compaction` block that the API returns. It summarizes the messages you sent.
3. On later requests, put that block first, in place of the messages it summarizes.

The third step is where the history gets shorter: the block substitutes for the old messages, so you stop sending those originals once you have it.